# How to meter input tokens correctly once prompt caching is on

A usage dashboard that sums only `input_tokens` undercounts as soon as a Claude Messages API application enables prompt caching. That field covers just the uncached tokens after the last cache breakpoint. These steps fix the metric with the Python SDK.

**1. Add all three usage fields.**

```python
import json
import anthropic

client = anthropic.Anthropic()

response = client.messages.create(
    model="claude-opus-5-6",
    max_tokens=1024,
    system=[
        {
            "type": "text",
            "text": long_document,
            "cache_control": {"type": "ephemeral"},
        }
    ],
    messages=[{"role": "user", "content": question}],
)

usage = json.loads(response.usage.model_dump_json())
total_input_tokens = (
    usage["cache_read_input_tokens"]
    + usage["cache_creation_input_tokens"]
    + usage["input_tokens"]
)
```

If `long_document` is 200k tokens and already cached, and `question` is 50 tokens, the fields read 200,000, 0 and 50. The true total is 200,050, although `input_tokens` says 50.

**2. Store the fields separately.** Each one is billed differently, and the breakdown also matters for understanding rate limit usage.

| Field | Meaning | Price |
|---|---|---|
| `cache_creation_input_tokens` | New tokens written to cache | Base input plus 25 percent (5-minute lifetime) or 2x base input (1-hour lifetime) |
| `cache_read_input_tokens` | Tokens retrieved from cache | A fraction of base input, with a per-model multiplier |
| `input_tokens` | Uncached tokens after the last breakpoint | Regular input |

Look up the read multiplier for each model in use, because no single figure covers them all.

**3. Leave breakpoints out of the cost formula.** They are free. One or four makes no difference by itself, since only the amount of content cached and read is billed.

**4. Chart writes against reads.** `cache_creation_input_tokens` and `cache_read_input_tokens` together show how effective the caching strategy is.